**Q: A teammate told me failed hooks in Claude Code show up as grey text in the transcript. Mine are red, and sometimes there's a yellow one. What do the colors mean?**

Your teammate is describing older versions. Claude Code 2.1.326, released November 16, 2026, improved how hook failures, blocks and timeouts appear in the transcript. Failures, which had been grey, became red. Yellow marks a hook that stops Claude. The release also put the reason directly under these entries, so you can read why a hook failed or why it stopped Claude in the same place. If your teammate still sees grey failures, comparing the output of `claude --version` on both machines will show whether theirs predates 2.1.326.